**Q: Got a short, copy-pasteable prompt for getting Claude Fable 5 to farm out work to helper agents?**

Two sentences are enough:

```text
Delegate independent subtasks to subagents and keep working while they run. Intervene if a subagent goes off track or is missing relevant context.
```

The first sentence tells Claude Fable 5 what to hand off, namely independent subtasks, and asks it to continue working rather than wait for each subagent to return. The second keeps it supervising, so it steps in when a helper drifts or lacks information. Claude Fable 5 dispatches parallel subagents more readily than prior models, and explicit guidance on when delegation is appropriate is recommended.